A `user.interrupt` sent to a Claude Managed Agents session that is paused at its budget is accepted but ignored. No event for it appears on the stream, neither a queued copy with `processed_at` set to `null` nor a processed copy with a timestamp. This matters to any UI that waits for the echo before updating. Outside a budget pause the interrupt shows up in both forms, but during one the UI has nothing to react to.